**Shortest path to showing only cost and latency, with friendlier headings, in a hillclimb report?**

Write a `perf_fields` list into `.claude/hillclimb/<flow>/_state.json`, replacing `<flow>` with your flow's directory name. Each entry needs an `id` and may add a `label` and a `unit`:

```json
{
  "perf_fields": [
    { "id": "cost_usd", "label": "Cost", "unit": "USD" },
    { "id": "latency_s", "label": "Latency", "unit": "s" }
  ]
}
```

The built-in adapter, which reads the run directory and produces the `hillclimb/v2` `state.json` for the renderer, passes `perf_fields` through when that file contains it. It does the same for `metrics`, so graded columns can be overridden there too. No custom adapter is involved.